Server errors from the Claude API, with status codes of 500 and up, call for a later retry. In Python they are caught together with any other API error that earlier, more specific clauses like `RateLimitError` or `BadRequestError` did not cover. The clause for this is `except anthropic.APIStatusError as e`, listed below those specific ones. Inside it, `e.status_code` identifies server failures and `e.message` explains the rest.

```python
try:
    response = client.messages.create(...)
except anthropic.RateLimitError:
    print("Rate limited")
except anthropic.APIStatusError as e:
    print("Retry later" if e.status_code >= 500 else e.message)
```